**A subagent was handed a PDF-style document that the model request couldn't take, and its unrelated tool calls all came back as errors. How are those connected?**

One error can cause both. In a Claude Managed Agents (beta) session with async tools, an image, a document, a URL, or a file that the Messages API can't accept can produce an `exhausted` error, meaning a `session.error` event whose `retry_status` has the type `exhausted`. On a subagent's thread, that error isn't a stop. The server ends the thread's scripts and closes their calls, including calls that were waiting on you, and each closed call gets a result with `is_error` set to `true`.

This rule is specific to subagent threads. On the primary thread, the same kind of error is a stop.